When follow-up work depends on everything a Claude Code subagent already did, including each tool call, each result, its reasoning, and whatever its own background subagents delivered during the run, the feature that preserves all of it is resuming the subagent. Check your version if the latest steps seem to be missing. In releases earlier than v2.1.304, messaging or resuming a subagent immediately after it finished could leave it without its most recent work.